**DateTime parse errors in the TRES MCP GraphQL API**

A DateTime parse error signals that a date value has the wrong format, according to the tres-settings-management skill in the TRES Finance plugin for Claude Code. The skill states that values must be written in ISO 8601 with a timezone. Its example of a correctly formatted value is:

```
"2025-01-01T00:00:00+00:00"
```